A freelance developer, Gabriel, has a client's user-directory API and is deciding how to expose it to a model. His first draft has one tool per endpoint and loose names.

The quality checklist in the mcp-builder skill's Node/TypeScript SDK v2 guide (anthropics/skills) points another way for Model Context Protocol (MCP) tools. Tools should enable complete workflows, not just wrap API endpoints. Names should be snake_case with a service prefix, as in `example_search_users`. Every tool needs a `title`, a `description` that says when to use it, and correct `annotations`. The guide's minimal tool shows where those fields go:

```typescript
server.registerTool(
  "example_greet",
  {
    title: "Greet",
    description: "Greet someone by name",
    inputSchema: z.object({ name: z.string().describe("Who to greet") }),
    annotations: { readOnlyHint: true }
  },
  async ({ name }) => ({ content: [{ type: "text", text: `Hello, ${name}!` }] })
);
```

Gabriel regroups his endpoints around whole tasks and fills in all three fields for each tool.